Quality lost to an overly aggressive saving is the hazard that sets the sequence of Claude API cost work. Caching prompts, batching and cleaning up inputs, outputs and loops carry no such hazard, so a project collects those free wins at the start. Only afterward does it turn to the changes that affect the model's capability, where overshooting does harm: setting a budget, adjusting effort, choosing a different Claude model or adopting a multi-model architecture. This later group is named tradeoffs.